With his test questions and their answers sitting in a spreadsheet, Kwame, a QA tester at a travel company, needs to know what file shape to save them in. The questions check whether a language model can use his team's booking-lookup tools.

The MCP Server Evaluation Guide, found in the mcp-builder skill of Anthropic's anthropics/skills repository, specifies XML as the output format for evaluations of an MCP server (a server that provides tools to an LLM):

```xml
<evaluation>
   <qa_pair>
      <question>Your question here</question>
      <answer>Single verifiable answer</answer>
   </qa_pair>
</evaluation>
```

The root element is `<evaluation>`. It contains `<qa_pair>` elements, and each pair holds one `<question>` and one `<answer>`. The answer is a single verifiable value. Since the guide calls for 10 questions, Kwame turns each spreadsheet row into its own `<qa_pair>` inside one `<evaluation>` element.